The `k12-check-for-understanding` skill, published in anthropics/k12-teacher-skills, has Claude name the kind of next step for each response in its teacher notes. A prerequisite gap means prior-grade content is not yet secure, and an on-grade confusion concerns the standard's own demand. Claude then makes the step concrete from the retrieved guidance by giving the specific sub-skill, representation or task type. A prerequisite-gap row routes to a named prior standard code, never to "review earlier work."